**Q: I already have a key from the Claude Console. Can I paste it into Claude Desktop for the Claude Platform on AWS provider?**

That key won't work. The Claude Platform on AWS provider in Claude Desktop on 3P doesn't accept Claude Console keys. Generate one in the AWS Console instead, under **Claude Platform on AWS > API keys**. Then check permissions: the IAM principal (the AWS identity the key belongs to) needs `aws-external-anthropic:CallWithBearerToken`, along with the other permissions listed under IAM policies for Claude Platform on AWS. Bear in mind that an API key is meant for trying the connection. Everyone shares one long-lived key, which means requests aren't tied to individual people.